**Key** is the field that holds your API key for Claude in the new Microsoft Foundry portal. To reach it, select **Build** in the upper-right navigation, then **Models** in the left pane, open your Claude deployment, and go to the **Details** tab. The same tab lists **Target URI**, your endpoint URL. Never commit the key to version control or share it publicly, because anyone with it can make requests to Claude through your Foundry resource.